**How can I find out what size Claude shrank my image to after the call is done?**

Calculate it. `resized_size`, the Python reference helper for pre-resizing images before upload, does this job too. Give it the width and height you uploaded, plus the limits for the resolution tier of the model you called, and it returns the dimensions of the image Claude processed. Those are the numbers you rescale coordinates against.

```python
import math

def count_image_tokens(width, height):
    return math.ceil(width / 28) * math.ceil(height / 28)

def resized_size(width, height, max_edge=1568, max_tokens=1568):
    def fits(w, h):
        return (
            math.ceil(w / 28) * 28 <= max_edge
            and math.ceil(h / 28) * 28 <= max_edge
            and count_image_tokens(w, h) <= max_tokens
        )

    if fits(width, height):
        return (width, height)
    if height > width:
        resized_h, resized_w = resized_size(height, width, max_edge, max_tokens)
        return (resized_w, resized_h)
    aspect_ratio = width / height
    lo, hi = 1, width
    while lo + 1 < hi:
        mid = (lo + hi) // 2
        if fits(mid, max(round(mid / aspect_ratio), 1)):
            lo = mid
        else:
            hi = mid
    return (lo, max(round(lo / aspect_ratio), 1))

print(resized_size(1075, 1520))  # (924, 1307)
```

The defaults cover the standard tier. High-resolution-tier models need `max_edge=2576` and `max_tokens=4784`, and the wrong pair silently shifts every coordinate. PDF uploads don't qualify, since their pixel dimensions are unknown to you.